**Keeping Claude Desktop settings next to the rest of the infrastructure**

Priya runs IT for a logistics company. Every time she changes the settings of the company's Claude Desktop deployment, she takes screenshots of the console and pastes them into a wiki so that the team can see what changed. Her other systems live in Git and roll out through a pipeline, and she wants the same here.

The Admin API fits. The configuration that she edits in the Enterprise Admin Console is also available through it as one JSON document, at `https://api.anthropic.com/v1/organizations/desktop_config`. A GET request reads the document, and a POST request replaces the whole of it. Priya can commit the JSON file to version control and let a pipeline apply it. She needs an Admin API key, created by the Primary Owner, with the `read:desktop_config` scope for reading and `write:desktop_config` for replacing.